Inside an MCP tunnel image built for a TLS-intercepting forward proxy in Claude Enterprise, the proxy's certificate authority (CA) certificate lands at `/etc/ssl/certs/forward-proxy-ca.crt` with mode 644. The last of these four lines puts it there:

```dockerfile
# check=skip=InvalidDefaultArgInFrom
ARG IMAGE
FROM ${IMAGE}
COPY --chmod=644 forward-proxy-ca.crt /etc/ssl/certs/forward-proxy-ca.crt
```

Create the file next to the saved `forward-proxy-ca.crt` certificate, and name it `Dockerfile`.